A RAG (retrieval-augmented generation) pipeline embeds two kinds of text: the passages it stores and the questions it searches with. Telling Voyage AI which kind a given input is can produce dense vectors better suited to retrieval and, in turn, better results. The setting that carries this information is `input_type`, which takes `"query"` or `"document"`. For any retrieval use case it should be neither omitted nor set to `None`. An HTTP request that embeds a question looks like this:

```bash
curl https://ai.mongodb.com/v1/embeddings \
  -H "Content-Type: application/json" \
  -H "Authorization: Bearer $VOYAGE_API_KEY" \
  -d '{
    "input": ["How do plants produce oxygen?"],
    "model": "voyage-4",
    "input_type": "query"
  }'
```